Partway through reading, a researcher may realize that a particular mechanism, population or intervention is barely covered by the papers gathered so far. The existing plan can be extended to close that gap. The researcher names the gap and asks Claude to run a targeted PubMed search through the PubMed connection. The papers found are evaluated, the most relevant ones go into the roadmap document that guides the literature review, and Claude indicates their place in the reading sequence.